**`estimated_input_cost`: a pre-flight figure for `claude-opus-5-6` in Python**

The expression `count_response.input_tokens * 0.000004` converts a token count into dollars for a Claude API request that has not been sent yet. `count_response` comes from `client.messages.count_tokens`, called in the Anthropic Python SDK with the same model, messages and system prompt that the real request will use. The constant is the $4-per-1M-token input price of `claude-opus-5-6`. Output tokens are not part of the result.

```python
import anthropic

client = anthropic.Anthropic()
system = "You review Python code."
messages = [{"role": "user", "content": "Review this function: def add(a, b): return a - b"}]

count_response = client.messages.count_tokens(
    model="claude-opus-5-6",
    messages=messages,
    system=system
)
estimated_input_cost = count_response.input_tokens * 0.000004
```